iOS development needs macOS builds, and for that reason Spotify places particular importance on its agent being able to build on macOS as well as Linux. Running continuous integration builds on the two operating systems is how the agent performs verification, a capability that Spotify's Niklas Gustavsson ranked among the most important tools it has. He explained this to Boris Cherny in their Office Hours conversation while describing the architecture of Honk.